Status code 400 comes back on every request from a marina's berth-assignment bot, which drives a desktop booking chart by sight. The developer reused last season's request, still declaring `computer_20250124`, and pointed it at Claude Opus 5.5 on the Claude API.

The cause is the version of the computer use tool, the Claude Platform feature for screenshot, mouse and keyboard control. Some models, Claude Opus 5.5 on the Claude API among them, accept only the `computer_toolset_20260801` toolset and answer earlier versions with a 400 error. Moving to `computer_20251124` wouldn't help, since that is an earlier version too.

An integration built on `computer_20251124` or `computer_20250124` can be migrated to the toolset. The new declaration in `tools` needs no beta header:

```json
{"type": "computer_toolset_20260801"}
```

The bot's handler must also read the toolset's call format: `tool_use` blocks whose `name` is a member tool such as `left_click` and which carry `"toolset_name": "computer"`.